With an hour to review a triage memo full of citations, Gareth, a senior lawyer at a shipping company, wants to know which ones to check first. The memo came from `/demand-received`, a skill in the litigation-legal plugin of Anthropic's claude-for-legal repository, which tells Claude to tag every citation with its origin. That includes the sender's authorities, the rationales for response options and any research pulled for the merit assessment.

Citations retrieved from a legal research connector are tagged `[Westlaw]`, `[CourtListener]`, `[Trellis]`, `[Descrybe]` or the MCP tool name. Web results get `[web search — verify]`, citations recalled from training data get `[model knowledge — verify]`, and those supplied in the demand itself get `[user provided]`.

Gareth should start with the tags that say `verify`, because the skill says those carry higher fabrication risk. It also says never to strip or collapse the tags.